**Running a subagent without CLAUDE.md files**

A custom or plugin subagent in Claude Code may work better without the user, project and local CLAUDE.md files in its context. Version 2.1.271 (September 14, 2026) made it possible to leave those three kinds of file out. Managed policy files were the exception and still loaded, so this was no way to skip them. The option was named `omitClaudeMd`, and it could be set in the agent's frontmatter or in `--agents` JSON.